# Organisation Details in a Xero Month-End Close

The month-end-prep skill in Anthropic's Small Business plugin guides Claude through closing a business's books for the month. When the ledger is kept in Xero, some steps depend on where the organisation is and which currency it uses, and the skill's Xero reconciliation reference explains how to find out.

Two tools in the Xero connector supply the details. `get_organisation_info` returns the organisation's base currency and its country. `get_organisation_financial_year` returns the financial year end. The reference cautions that its tool names were taken from the connector's published surface, so each one should be confirmed against the connected server before the first live close.

These are one-time reads. The skill tells Claude to make them once, at the start of the close, and only if the business context does not already carry the currency, country and year end.

One use of the details is interpreting the skill's numeric thresholds. The close works with thresholds of 0.50, 0.01 and 25, and all three are amounts in the organisation's base currency. The 0.01 figure appears in duplicate detection, where two Xero documents count as having the same `total` if they fall within 0.01 of each other in the business currency. For an organisation whose base currency is AUD, that tolerance is AUD 0.01.

A second use comes at Step 9 of the close. That step can offer `/tax-prep`, but the offer is for US businesses only. The organisation details read from Xero decide whether Step 9 makes the offer at all, so an organisation outside the United States does not receive it.